**Q: I support teammates on Mac, Windows and Linux. Where does Claude Desktop keep its MCP logs on each?**

Claude Desktop writes its Model Context Protocol (MCP) log files to a different directory on each operating system:

- macOS: `~/Library/Logs/Claude`
- Windows: `%APPDATA%\Claude\logs`
- Linux: `~/.config/Claude/logs`

Two kinds of file are in that directory. `mcp.log` holds general logging about MCP connections and connection failures, and each file named `mcp-server-SERVERNAME.log` holds the stderr output of the named server. Send teammates to this directory when a local server doesn't show up in Claude Desktop, or when Claude tries a server's tools and the calls fail.